**Q: MultiVI: RNA object and ATAC object have different numbers of cells. Fix?**

Keep the same cells in the same order in both objects. That is the instruction for mismatched cell counts between modalities in the troubleshooting guide of the scvi-tools skill, which belongs to Anthropic's Bio-Research plugin in the anthropics/knowledge-work-plugins repository. Take the intersection of the cell names (`obs_names`) from the RNA and ATAC data, then subset each object to that shared list. Because both are indexed by `common_cells`, they end up holding identical cells in matching order.

```python
common_cells = adata_rna.obs_names.intersection(adata_atac.obs_names)
adata_rna = adata_rna[common_cells].copy()
adata_atac = adata_atac[common_cells].copy()
```